The HR manager of a retail chain has two requests on her desk: rules on what staff wear, and rules on time off. She asks whether both need a state-by-state check. Under the `policy-drafting` skill in the employment-legal plugin of Anthropic's claude-for-legal repository, the second step is a jurisdictional scan. Claude goes through each state or country in the company's footprint, the places where it has employees, and asks whether that jurisdiction has a specific rule on the topic. When a topic has no jurisdictional variance, the skill tells Claude to skip the step, and it names dress code as its example. Paid leave, by contrast, appears in the skill's table of topics that commonly vary. The dress code draft can go straight to the core policy, while the time-off draft gets the scan.